**Giving a GitHub workflow an Azure identity**

Gareth manages Azure for a manufacturing firm that already has a Claude model deployed there. Developers want their GitHub workflow to use that deployment, and he needs to know which identity to create and which role to assign.

Claude Code GitHub Actions authenticates to Microsoft Foundry with the OpenID Connect (OIDC) token GitHub issues to the workflow. Gareth registers a Microsoft Entra application and adds a federated identity credential that trusts tokens GitHub issues to the repository. A user-assigned managed identity can stand in for the application, and either one has a client ID. He then assigns it the `Foundry User` role on the Foundry resource.

Three values become repository secrets:

| Secret | Value |
| - | - |
| `AZURE_CLIENT_ID` | client ID |
| `AZURE_TENANT_ID` | Microsoft Entra tenant ID |
| `AZURE_SUBSCRIPTION_ID` | Azure subscription ID |